`project_ids[]` is a filter on the Claude Compliance API's remote session list, `GET /v1/compliance/apps/sessions/remote`, which lists sessions that run in the cloud. If the endpoint cannot apply the filter, it answers with HTTP 400 and the error type `invalid_request_error`. A malformed value produces this message:

```text
project_ids[] holds a value that is not a valid project id.
```

Retrying the unchanged request does not help. Correct the value and send the request again.